**Big uploads time out in Inference hooks before our scanner even starts. Why?**

Transfer time counts against the limit. With file checks on, Anthropic sends your AI security server (the HTTPS service that returns allow or deny verdicts) a file frame for each checked upload, and file frames have their own setting, **File verdict timeout (ms)**. It accepts 1 to 10,000ms and defaults to 10,000ms, which is already the maximum. That budget includes sending the frame, so a large frame on a slow link can use it up while still in transit.

This setting is separate from the verdict timeout for prompts and tool call frames, which defaults to 5,000ms. Inference hooks are available only to Claude Enterprise organizations.